Questions about events from August 2026 fall after the point through which Claude Fable 5.2, Claude Haiku 5.5 and Claude Opus 5.5 have their most extensive and reliable knowledge, which is June 2026. Two models in the current Claude lineup extend that point, known as the reliable knowledge cutoff, to October 2026. Those two are Claude Opus 5.6, the current Opus model, and Claude Sonnet 5.6.